Marta, a backend developer, wrote a Claude Code skill that declares a security check in its YAML frontmatter, meant to run before every Bash command. She invoked the skill, Claude ran three commands, and the check never started.

Her first step is to type `/hooks` in the same session. That command lists the configured hooks, which are the handlers Claude Code runs automatically at set points in a session. If the skill's hooks appear, they were registered and the problem is why they aren't firing. If none of them appear, two causes are likely: the skill may be under a plugin-only lock set by an administrator, or it may be past a hook limit. In both cases the skill still runs, but without any of its frontmatter hooks. When neither case applies to her setup, Marta should check whether the frontmatter failed to parse.